**Choosing a repository in the Sync from GitHub dialog**

The **Sync from GitHub** dialog in claude.ai **Organization settings** has a repository list that shows private and internal repositories. You can search it or type the repository as `owner/repo`. When the repository you want is absent, select the **Install the Claude GitHub App** link at the bottom of the list; when the list holds no repositories at all, an install button appears there instead. On GitHub, give the app access to the repository, then come back to the dialog.